# Decision guide: video and screen share in Zoom RTMS

This guide uses the enum values that the Zoom plugin's `rtms` skill records in its RTMS data types reference (repository `anthropics/knowledge-work-plugins`, folder `partner-built/zoom-plugin`). RTMS is the Zoom interface through which a client receives media such as video and screen share data.

**Camera video or shared screen?** `MEDIA_DATA_TYPE` gives each kind of media its own bit. Camera video is `VIDEO` = 2 (`0x01 << 1`) and screen share is `DESKSHARE` = 4 (`0x01 << 2`). The remaining flags are `AUDIO` = 1 (`0x01`), `TRANSCRIPT` = 8 (`0x01 << 3`), `CHAT` = 16 (`0x01 << 4`) and `ALL` = 32 (`0x01 << 5`).

**How many frames per second?** Frame rate decides the `MEDIA_PAYLOAD_TYPE`, for video and share alike.
- At 5 fps or lower, use 5 `JPG` or 6 `PNG`.
- Above 5 fps, use 7 `H264`.

**Whose video?** Two `MEDIA_DATA_OPTION` values apply. To follow whoever is speaking, pick 3 `VIDEO_SINGLE_ACTIVE_STREAM`, the active speaker's video. To watch a single participant chosen by hand, pick 4 `VIDEO_SINGLE_INDIVIDUAL_STREAM`. Values 1 (`AUDIO_MIXED_STREAM`, all audio combined) and 2 (`AUDIO_MULTI_STREAMS`, audio per participant) concern sound only.

**How large a picture?** `MEDIA_RESOLUTION` offers four sizes:
- 1 `SD`: 854x480 or 640x360
- 2 `HD`: 1280x720
- 3 `FHD`: 1920x1080
- 4 `QHD`: 2560x1440

Putting the answers together, active speaker video at 1280x720 and more than 5 fps means media type 2, payload type 7, data option 3 and resolution 2.